**`"defer_loading": True` beside an ordinary declaration**

`"defer_loading": True` lets one `tools` list hold hidden tools next to visible ones in mid-conversation tool changes, a Claude API beta (header `inline-tools-2026-09-15` or `mid-conversation-tool-changes-2026-07-01`; not Claude Sonnet 5). In this Python list, `get_weather` has only `name`, `description` and `input_schema`:

```python
tools = [
    {"name": "get_weather", "description": "Get weather",
     "input_schema": {"type": "object", "properties": {"city": {"type": "string"}}}},
    {"name": "get_forecast", "description": "Get 5-day forecast",
     "input_schema": {"type": "object", "properties": {"city": {"type": "string"}}},
     "defer_loading": True},
]
```

The deferred `get_forecast` is known to the request but is not loaded into the model's context until a `tool_addition` block surfaces it.